Someone who wants to change Claude Code's behavior or appearance does not have to write the code by hand. They can ask Claude within Claude Code, and Claude can produce the TypeScript, handle the installation, and hot reload the result in the current session. What gets created is a mod, the customization function Anthropic introduced on October 1, 2026. Writing one personally remains an option.